**An annotated trace: two turns with Claude's code execution tool**

Below is a log of content block types from two Claude API requests that declare the server-side code execution tool as `{ "type": "code_execution_20260120", "name": "code_execution" }`. The user first asks for a script that summarizes an uploaded CSV, then asks to rerun it.

```
turn 1
  text
  server_tool_use
  text_editor_code_execution_tool_result
  server_tool_use
  bash_code_execution_tool_result
  text
turn 2 (same container)
  server_tool_use
  bash_code_execution_tool_result
  text
```

**Interleaving.** Text and tool result blocks alternate within one response. Four types show up here. A fifth, `code_execution_tool_result`, is possible when another tool in the request names code execution in its `allowed_callers`.

**The `text` lines.** These hold Claude's explanation.

**The `server_tool_use` lines.** Each one records what Claude is doing. In turn 1 they cover writing the script and then running it.

**The `text_editor_code_execution_tool_result` line.** A file operation reports its result in this type, which in this log means the creation of the script.

**The `bash_code_execution_tool_result` lines.** Output from executing code lands here. To learn whether the run succeeded or failed, the application checks `return_code`.

**Why turn 2 creates no file.** The application extracted `container.id` from the first response and passed it to the second request. A container is the isolated sandbox where the code runs, and reusing it kept the script available. Reuse maintains files. It also maintains Python variables when programmatic tool calling is in use, which is the feature where Claude's script invokes tools from inside the container. Containers persist for 30 days.